Dmitri maintains a support-ticket assistant built on the Agent SDK. His team runs it as an ordinary application and also ships it to field staff as a compiled single-file executable. Requests have started failing with a 400 and the error code `claude_code_version_too_old`.

An Agent SDK package bundles its own Claude Code binary, and the Claude API checks the version reported by the binary that made the request. When that bundled binary is below the minimum for the selected model or for the organization, Dmitri has to upgrade the SDK package and then restart his application. The compiled single-file executable needs one more step: he must rebuild it. These update steps apply outside a self-hosted environment.